**Q: New to this API. If I want to change one Claude Tag setting on a Slack channel, do I have to send all the other settings too?**

You don't. Update Slack Channel in Anthropic's beta Organization API is a partial update of the settings a channel stores:

```
POST /v1/organizations/claude_tag/slack_channels/{id}
```

Any setting you omit stays as it was. A setting you send as null is cleared, and the channel then inherits it. The request is all or nothing: if even one value is refused, none of the settings in that request is stored. Group direct messages are an exception to the whole operation, since they take no settings and an update of one returns 400.